Production data access is the first item on the week-one request list in Anthropic's article "Don't let infrastructure slow down your agent build." The request is for read-only access to the data sources that hold the workstream's inputs and outputs. Business unit IT or central platform infrastructure teams usually own it. What can slow it down, the article says, is obtaining approvals and sign-offs from the requisite teams.